Three details reveal which Google Cloud variant a Claude Messages request follows: the host, where the model is named and where the version goes. A request to `claude.googleapis.com` ending in `/invoke/v1/messages`, with an `anthropic-version: 2026-10-21` header and `"model": "claude-opus-5-5"` in the JSON, matches the Anthropic managed example. One sent to `aiplatform.googleapis.com`, with `claude-opus-5-5:rawPredict` in the path and `"anthropic_version": "2026-10-21"` in the JSON, matches the Google managed example.